A legal-citation checker written in Python digs status numbers out of exception text to decide whether a bad key or a bad request caused a failure. The string handling is brittle, and a TypeScript companion tool has copied it.

Both Claude SDKs already provide a class for each common 4xx status, with the same names in each language. Python keeps them in the `anthropic` package, and TypeScript exposes them as properties of `Anthropic`.

| Status | Class |
| --- | --- |
| 400 | `BadRequestError` |
| 401 | `AuthenticationError` |
| 403 | `PermissionDeniedError` |
| 404 | `NotFoundError` |
| 409 | `ConflictError` |
| 413 | `ContentTooLargeError` |
| 422 | `UnprocessableEntityError` |
| 429 | `RateLimitError` |

```python
try:
    check_citations(brief)  # the app's own Claude call
except anthropic.AuthenticationError:
    report("Check the API key")
except anthropic.BadRequestError:
    report("Fix the request")
```

Each class also catches its subclasses, so narrower classes belong first. A status with no class of its own, such as 402, needs a broader class and a status comparison.